A general counsel trained in the United States has inherited a commercial dispute headed for trial in London. Her local team mentions that the engineer's written trial evidence must meet strict formal rules, and she wants to know what they are.

The deposition-prep skill in Anthropic's litigation-legal plugin (claude-for-legal repository) summarizes them. According to the skill, PD 57AC applies when the user's jurisdiction includes England & Wales and the request is for a trial witness statement for the Business & Property Courts, or any CPR-governed proceeding. The skill lists what such a statement must do:

- be in the witness's own words;
- contain no argument;
- identify the documents the witness used to refresh their memory;
- carry the required confirmation of compliance and the legal representative's certificate.

The engineer's statement has to satisfy all four points.